**Newbie here. What's the smallest Python setup for a solo Managed Agent that has a mentor model but no helpers?**

The mentor is called an advisor in Claude Managed Agents (beta): a model the primary thread consults mid-turn. The catch is that a `multiagent_20261001` block has `subagents` and `workflows` turned on by default, so a solo agent must disable both explicitly. With the Python SDK:

```python
agent = client.beta.agents.create(
    name="Backend engineer",
    model="claude-sonnet-5-6",
    system="You implement backend features end to end.",
    multiagent={
        "type": "multiagent_20261001",
        "advisor": {"type": "enabled", "model": "claude-opus-5-6"},
        "subagents": {"type": "disabled"},
        "workflows": {"type": "disabled"},
    },
)
```

This agent runs on `claude-sonnet-5-6`, does the work itself, and takes guidance from `claude-opus-5-6`. The SDK sets the `managed-agents-2026-04-01` beta header for you.